A regional construction firm buys Claude through a reseller. Its office administrator has been handed a setup checklist that says to open a usage page and enter a monthly cap for Claude in Slack, and he can't get to the page. He hasn't made a mistake.

The checklist describes the Claude Tag spend limit, the cap on how much of an organization's usage balance Claude Tag can use each month, normally entered at `claude.ai/admin-settings/usage/claude-tag`. For an organization that bills through a reseller, that page is not available and the steps for setting a spend limit don't apply. The firm's usage is funded through the reseller instead, so he can strike those steps from his checklist.